**The "Stop hook says" line in a Claude Code transcript**

A terminal transcript line such as `Stop hook says: Please run the test suite before finishing` means that a `Stop` hook, which runs when Claude Code's main agent finishes responding, passed Claude a last instruction. The text counts as feedback and isn't an error, and the conversation continues so Claude can act on it. The hook produced the line by returning this JSON:

```json
{"hookSpecificOutput": {"hookEventName": "Stop", "additionalContext": "Please run the test suite before finishing"}}
```

The instruction travels in `additionalContext`, nested under `hookSpecificOutput`.